**Model** is the Claude Tag setting that determines which model Claude replies with in Slack. Claude Tag is available on Team and Enterprise plans and is managed at `claude.ai/admin-settings/claude-tag`. The setting appears at two levels. At the top of the Claude Tag page, **Model** changes the default everywhere. On a workspace's or channel's page, **Model** changes it for that one place, replacing the model inherited from above.